Make something new is an area of the Artifacts page in Claude's sidebar. It lets you begin a new artifact by picking the kind you want. Artifacts are pieces of work, such as documents, slide decks or designs, that Claude builds and keeps on their own shareable pages. The same Artifacts page also stores everything you have already made.